**Q: When I run the ip-legal cease-and-desist skill in send mode, where does the finished letter end up?**

The cease-desist skill, part of the ip-legal plugin in Anthropic's claude-for-legal GitHub repository, tells Claude to write the letter as a Word file using the `docx` skill. In send mode (`/ip-legal:cease-desist --send`), the file goes under the matter folder:

```
<matter-folder>/cease-desist/<slug>/draft-v<N>.docx
```

At practice level, without a matter folder, the path drops that prefix:

```
cease-desist/<slug>/draft-v<N>.docx
```

The document is formatted as a letter following the skill's draft structure. Claude is also told to strip the work-product header from the outgoing letter, which goes to the other side. The internal draft, the pre-send brief and the triage memo do carry that header.